**`$e->response` and `->raw`: the two sources of response headers**

`$e->response` is where the Claude API PHP SDK makes response headers available when a call ends in an error: it sits on the exception that the code catches as `$e`. Its counterpart for successful calls is the HTTP response returned by a `->raw` method such as `$client->messages->raw->create()`, whose headers are read with `getHeaderLine()`. Which of the two applies depends on how the call ended, so header-reading code covers the return value and the exception separately.